# Questions and Answers: Claude Academy's "AI Fluency for builders"

**I work in product but don't think of myself as an engineer. Is this course meant for me?**
Yes. The course is aimed at builders, a group it describes as product people, designers and makers.

**How much time does the first lesson take?**
Lesson 1, titled "Welcome to AI Fluency for builders", is 15 minutes long. Its introductory video lasts 4 minutes, and the lesson also includes an exercise and reflection questions.

**What does the course mean by AI Fluency?**
A person with AI Fluency works with AI effectively, efficiently, ethically and safely. All four qualities are part of the definition.

**Does it say what I can hand over to AI?**
It draws a line between two kinds of work. Implementation is usually safe to delegate to AI. Judgment usually is not. The course qualifies both statements with "usually", so neither is an absolute rule.

**When AI work goes wrong, what is typically the cause?**
The course traces most AI failures to something that happened earlier: a failure of description, of discernment or of diligence. A builder facing a bad result therefore has reason to examine those earlier steps.

**Where do those three terms come from?**
Description, Discernment and Diligence are competencies in the 4D Framework, which Delegation completes. The first lesson previews the framework, and the second lesson introduces it.

**Do I have to use Claude for the first exercise?**
No. The exercise, which produces a reusable context document called a builder brief, can be done with Claude or with any AI assistant.